**Decision guide: what belongs in a Configure profile**

The Configure Memory plugin, listed in the Claude marketplace, works with a Configure profile, the memory that a user keeps across AI assistants. Three questions help in deciding how to use it.

**Is it a memory or preference already held by another assistant?** Carrying these over is the use the plugin's listing leads with. It says a user can bring memories and preferences from ChatGPT and other assistants, so that Claude knows how that person likes to work from the very first conversation.

**Does it fall into a category the listing warns against?** If so, it stays out of the profile. The listing tells users to keep out the following:

- passwords
- payment and health details
- government IDs
- other people's private information

A preferred writing style is a working preference and is not on that list. A card number is a payment detail, and a passport number is a government ID, so both are covered by the warning.

**Which tools are available for working with the profile?** The plugin provides five. Two have names about looking at the profile: `configure_profile_read` and `configure_profile_search`. Two have names about saving to it: `configure_profile_remember` and `configure_profile_remember_many`. The fifth, `configure_profile_forget`, is named for removal. The warning about passwords, IDs and the other categories concerns what the profile holds, so it is worth checking before asking Claude to remember something.